**How can I trace which role deleted an object in our EFS bucket, and who besides Anthropic could have done it?**

Turn on CloudTrail data events for the bucket. Each delete that a role makes is then recorded, and the event names the role and its source identity. Lifecycle expiry doesn't appear in those events, so an object that aged out leaves no such entry.

On who else could: anyone in the AWS account holding the Enterprise Frontier Safeguards (EFS) bucket who can create IAM roles, or who has wide S3 and KMS rights, is able to delete files. The same people can read transcripts, review files and file metadata, and can cut off Anthropic's access. Weigh that before sharing the account.